# Design note: rolling out broker sign-in for a Claude Desktop on 3P gateway

**Goal.** Users of Claude Desktop on 3P sign in to the inference gateway through the operating system's Microsoft Entra broker, selected by setting `inferenceGatewayOidcAuthFlow` to `broker`. That flow uses Web Account Manager on Windows or Company Portal on macOS and does not work on Linux. The identity provider is described in the `inferenceGatewayOidc` object.

**Key choice.** `inferenceGatewayOidc` (since 1.6889.0) is deprecated. The successor is `inferenceIdpOidc` (since 2.7032.0) with `inferenceCredentialKind: "external-idp"`, and the switch should wait until all desktops in the fleet are on a release that reads them. Waiting is possible because the older key will keep working and no end date has been set.

**Delivery.** An MDM profile, the local configuration file and the Enterprise Admin Console all apply this key without user approval. A bootstrap server differs: its value takes effect only once the user approves it, unless machine-scoped device management set the server's address. `trustBootstrapDelivery` overrides that default.

**Broker failures.** Setting the boolean `browserFallback` moves the sign-in to the system browser when the OS broker is missing or reports a fault. It has two prerequisites: the redirect URIs of both the broker and browser flows are registered, and `resource` is left unset. Two consequences need to be accepted. After a fallback, any refresh token returned by the identity provider is stored by the app, and a Conditional Access policy that checks the device can refuse the browser sign-in.

**Callback referrers.** Besides the authorization URL's host, the app accepts the hostnames listed in `additionalRedirectReferrerHosts`, separated by spaces, as the referrer of the sign-in callback. If a callback is rejected for its referrer during the pilot, the app log names the host to add.